The remote session endpoints' second request budget is an additional Compliance API limit for sessions that run in the cloud. It is keyed to the parent organization and applies on top of the shared limit. A 429 from this budget always has a `retry-after` header of `1`, which is a minimum wait and not the actual reset time. Any `anthropic-ratelimit-*` headers on that response describe the shared limit, not this budget. If the 429 repeats, back off exponentially.